**Q: I handle estimating and supplier paperwork. When I give Claude for Manufacturing a quote, an old 8D and our terms, what does setup take from each?**

In the plugin's `onboarding` skill, a quote or estimate routes to Steps 9 and 10, which mine the quote layout plus labor, burden and margin if the quote states them. An NCR, 8D, trade memo or RFQ package routes to Step 9 for its template structure. A quality manual or certificate routes to Steps 8 and 7 for standards and revisions, certificate expiry and processes. A clause list or T&Cs goes to Step 8 for supplier clauses and commercial terms, and an approved supplier list also goes to Step 8, for approved suppliers by commodity.